**Q: I assumed that even with the Claude API skill, a team like Resolve AI's still works through each migration guide by hand. Is that what they reported?**

Resolve AI reported the opposite. The company said the Claude API skill, Anthropic's package of knowledge for writing Claude API code, helps its engineers adopt new model capabilities faster. It contrasted two ways of working: manually parsing migration guides and chasing every small API change, versus moving "from model release to implementation in a single guided pass." According to Resolve AI, its team can take the second path with the skill.